A developer's website generator for local gyms keeps producing cream pages with serif headings. He adds "don't use cream" to the prompt. The cream disappears, but now every gym gets the same new color scheme. Swapping in "make it clean and minimal" has a similar result.

The default design style of Claude Opus 4.8 is persistent. Generic instructions like those two tend to move the model onto a different fixed palette, and they do not produce variety. Two approaches work reliably. One is to specify a concrete alternative, with details such as hex colors and typography, because Claude Opus 4.8 follows explicit specs precisely. The other is to have the model propose options before building, which yields meaningfully different directions across runs and lets the user choose. Since each gym should look different, letting owners pick from proposals fits this generator.